**Decision guide: when the anthropics/claude-code dedupe command stops**

The anthropics/claude-code repository holds a command described as "Find duplicate GitHub issues", stored in `.claude/commands/dedupe.md`. It asks Claude for up to 3 likely duplicates of a given issue, and it names two points at which Claude should not proceed.

The first point comes before any searching. Claude uses an agent to answer these questions about the issue:

- **Is the issue closed?** If it is, Claude does not proceed.
- **Does the issue not need deduping?** The command's examples are positive feedback and broad product feedback that lacks a specific solution. An issue of this kind ends the run.
- **Has Claude already left a duplicates comment on it?** An earlier comment of that kind also ends the run.

Any one of the three is enough to stop. Among the command's example calls for the repository's GitHub script, `./scripts/gh.sh issue view 123` views an issue and `./scripts/gh.sh issue view 123 --comments` views it with comments.

The second point comes after the search. The command's examples for finding issues are `./scripts/gh.sh search issues "query" --limit 10`, which searches, and `./scripts/gh.sh issue list --state open --limit 20`, which lists. Claude feeds the earlier results into another agent that filters out false positives, the issues that are likely not actual duplicates of the original. One question then decides the outcome:

- **Do any duplicates remain after filtering?** If none remain, Claude is told not to proceed. If some remain, Claude goes on to post them with the repository's comment script.